**Q: We have a long account list and one thing we want to know about every company on it. Does Enginy's Claude plugin handle that kind of bulk research?**

It does, through the `ai-research-builder` skill. The Enginy plugin's Claude marketplace listing describes the skill as a way to research every company on a list with one question. The skill works by creating and testing AI Research fields or AI variables, which are the listing's names for the two things it can build. The listing gives three uses for them: classifying accounts, scoring how well a prospect fits, and saving facts for personalization. Testing is part of the described work, alongside creating the field or variable.